**Q: Adding another model to a multi-model stack is usually a slog in my experience. Lokalise must have had to rebuild a lot of backend to bring in Claude, yes?**

Not according to the Lokalise case study on claude.com. It describes integrating Claude into Lokalise's existing tools as straightforward, thanks to Anthropic's clear documentation and stable API performance. Lokalise CMO Etgar Bonar said: "Claude integrated seamlessly with our existing model infrastructure, requiring minimal adaptation and allowing us to rapidly deploy and iterate." The smooth integration let the localization company quickly stand up an A/B test framework, evaluate results across numerous language pairs (source and target language combinations) and begin deployment without major backend rework. The model it integrated was Claude 3.5 Sonnet.